### Why does one struct have both dog and cat fields?

**Question.** Curious newcomer. In an Anthropic Go SDK example I saw `DogBreed` and `CatBreed` in the same response struct. An animal can't be both, so what's going on?

**Answer.** That struct is a response union, a value that can be one of several variants. The SDK flattens all possible fields from the object variants into one struct:

```go
type AnimalUnion struct {
	Owner    Person `json:"owner"`     // Dog and Cat
	DogBreed string `json:"dog_breed"` // Dog only
	CatBreed string `json:"cat_breed"` // Cat only

	JSON struct {
		Owner respjson.Field
		// ...
	} `json:"-"`
}
```

The union also has its own `JSON` metadata, like other response structs. When a union can contain primitive values, those get fields next to the object properties, named with an `Of` prefix and tagged `json:"...,inline"`.